**How to Pass the Strategy Gate Before a TRES Finance Cost Basis Calculation**

TRES Finance cannot calculate cost basis for an organization that has no strategy defined. The tres-cost-basis skill for Claude Code enforces this with a prerequisite gate, so every calculation rests on an explicit choice. The gate runs automatically when a user asks to calculate or first seeks cost basis help. Claude's instructions are these.

1. Fetch the current strategy with the `getCostBasisStrategyByDate` query.
2. If it returns a valid `defaultStrategy`, tell the user which strategy is set and proceed.
3. If it returns null or an error, present all six methods (FIFO, LIFO, AVG, MAX_GAINS, MAX_LOSSES and FIFO_IMPAIRMENT) and ask the user to choose.
4. Save the choice with the update mutation.

```graphql
mutation UpdateCostBasisStrategyByDate(
  $defaultStrategy: CostBasisStrategy!,
  $strategyPeriods: [CBStrategyPeriodInput]!
) {
  updateCostBasisStrategyByDate(
    defaultStrategy: $defaultStrategy,
    strategyPeriods: $strategyPeriods
  ) {
    success
    message
  }
}
```

A user who wants only a single default gets an empty `strategyPeriods` array. For FIFO, the variables are:

```json
{
  "defaultStrategy": "FIFO",
  "strategyPeriods": []
}
```

After the strategy is set, Claude continues to the requested operation, which is typically triggering the calculation.

Both calls, like all others in the skill, go through the `user-tres-finance` MCP server, and the TRES Finance MCP connector is required. Variable keys and nested input fields must be camelCase, as `defaultStrategy` and `strategyPeriods` are above. The same rule makes `assetClassId` correct and `asset_class_id` incorrect.